An engineering group on AWS may need a Managed Agents agent that understands instructions in Hindi, alongside ordinary Messages API calls that reply in German. Among the AWS-related offerings, the one that lists Claude's multilingual support for both of those APIs is Claude Platform on AWS. The coverage there extends to all Claude models, and the capability is always on in either API. The two Amazon Bedrock offerings do not list Managed Agents for it.